`TUNNEL_TOKEN` is the token that cloudflared, the outbound connector in an MCP tunnel stack, uses when it connects to the tunnel edge. In MCP tunnels on Claude Platform, currently in research preview, this token is a common reason for a tunnel that won't connect. It can be wrong in three ways: it is missing, it has expired, or it was copied incorrectly. The cloudflared logs are the place to begin when a token problem is suspected.